To have a member's conversations, artifacts and workspaces stored where backup tooling could reach them, an admin of the Claude Science desktop app pointed the app at a managed folder, keeping that folder inside the member's home folder on a Mac. Existing work didn't follow; it remained in the previous folder and no longer appeared in Claude Science. The setting for this was `data_dir = "<path>"` in config.toml, placed above any line in square brackets. The desktop app has closed, and Claude Science now lives in Claude.